**Once ERP rules are applied on Tres Finance, how do you tell whether they actually cover everything?**

The tres-erp-rule-suggestions skill in the TRES Finance plugin relies on the presync report, which it calls the ground truth for validation. It tells Claude to export that report at two points. The first export comes before any rules are designed and shows the organization's current state. The second follows the application of the rules and is used to validate coverage.

Three signals in the report matter most, according to the skill: `no_account_matched` errors, the distribution of `COA Mapping Rule` values (COA meaning chart of accounts), and the net balances of clearing accounts. In the skill's clearing rules, for tags like SWAP or BRIDGE, `income_account` and `expense_account` point to the same account.